If a Claude Messages API request that points to an uploaded document worked yesterday and fails today, one cause to check is the document's expiry. Any message referencing a file past its expiry fails. Compare the current time with the file's `expires_at` value, which follows from the `expires_in_seconds` given at upload. Because that setting is fixed once made, Files API expiry can't be pushed back for the existing file.